**Running repository setup or maintenance through a Claude Code hook**

Repository setup and maintenance operations got a dedicated hook event in Claude Code on January 17, 2026, with version 2.1.10. The event was tied to command-line flags, and passing `--maintenance`, `--init` or `--init-only` to the CLI could trigger it. Hooks meant for this kind of work used the new event name, `Setup`.